**What would a Python function for contextual retrieval with Claude look like, and does the generated context go before or after the chunk?**

It goes before. The Claude Academy course on Claude with Google Cloud's Vertex AI defines `add_context(text_chunk, source_text)`, which builds a prompt asking Claude to situate the chunk, sends it as one user message, and returns Claude's text, a newline, then the original chunk. Note that `add_user_message`, `chat` and `text_from_message` are the course's own helper functions.

```python
def add_context(text_chunk, source_text):
    prompt = f"""
Write a short and succinct snippet of text to situate this chunk within the
overall source document for the purposes of improving search retrieval of the chunk.

Here is the original source document:
<document>
{source_text}
</document>

Here is the chunk we want to situate within the whole document:
<chunk>
{text_chunk}
</chunk>

Answer only with the succinct context and nothing else.
"""

    messages = []
    add_user_message(messages, prompt)
    result = chat(messages)

    return text_from_message(result) + "\n" + text_chunk
```